The `cold-call-prep` skill in Anthropic's claude-for-legal Law Student plugin puts one conditional tip in its post-drill summary. It applies when the student was shaky, meaning they guessed or hedged, on policy or theory questions, and it goes under "Before class tomorrow." The skill's wording is "read the dissent again — that's usually where policy questions come from."